**Which stream events should break my C# loop, and which should I just log? (Claude Managed Agents, beta)**

Two events break it. A `BetaManagedAgentsSessionStatusTerminatedEvent` always does. A `BetaManagedAgentsSessionStatusIdleEvent` does too, unless its stop reason is `BetaManagedAgentsSessionRequiresAction`, in which case you keep reading. Error events belong in the log only: a session that gives up follows the error with an idle or terminated event, and that later event is your exit. These cases go in the `switch (e.Value)` inside the loop, followed by `if (done) break;`.

```csharp
case BetaManagedAgentsSessionErrorEvent error:
    Console.Error.WriteLine($"Session error: {error.Error.Type.Raw()}");
    break;
case BetaManagedAgentsSessionStatusIdleEvent idle:
    done = idle.StopReason.Value is not BetaManagedAgentsSessionRequiresAction;
    break;
case BetaManagedAgentsSessionStatusTerminatedEvent:
    done = true;
    break;
```